December 14, 2026 ends one undercount of Cowork cloud-session connector use in the Claude Enterprise Analytics API, but some organizations can see low values after it as well. Those that use customer-managed encryption keys, or that operate under certain other data-handling restrictions, are affected whatever the date. Ask your Anthropic account team whether a restriction covers your organization before trusting `distinct_user_count` and `unclassified_call_count` (connector usage) or `distinct_connectors_used_count` (user activity).